**Who grants access to Enterprise Frontier Safeguards when Claude runs on Amazon Bedrock?**

*Our team calls Claude through Amazon Bedrock, and a colleague with Claude Console admin rights offered to turn on Enterprise Frontier Safeguards for us. Is that all it takes?*

No. For Amazon Bedrock, both steps happen on the AWS side: you get access to Enterprise Frontier Safeguards (EFS) through AWS, and you set it up through AWS. The Claude Console is not where EFS on Bedrock is requested or configured, so your colleague's admin role there doesn't cover it. Start with AWS's setup guide at https://docs.aws.amazon.com/bedrock/latest/userguide/anthropic-efs-enterprise-data-controls.html. EFS on Bedrock is in beta, and it goes live only after you connect your own Amazon S3 bucket.